# Troubleshooting Claude for Government: folders, startup, and missing Claude Code settings

These entries cover settings that tenant administrators and organization owners manage on the **Config** page of the Claude for Government admin portal.

**Mac users cannot pick any project folder in Claude Desktop.**
Check whether **Allowed workspace folders** contains only Windows entries, which leaves nothing for a Mac. Add a Mac path or one beginning with `~`, the member's home folder on both systems.

**A Windows member's OneDrive Documents folder is not allowed although `~/Documents` is listed.**
That entry points to the local Documents folder in the user profile. Reach the redirected folder with a variable such as `%OneDriveCommercial%` or `%OneDrive%`. For Code sessions, which create many files, consider also listing an unsynced local folder such as `~/ClaudeWork`.

**Claude Code does not start.**
A message telling the member to update means that their version is below **Minimum Claude Code version**. The command-line tool also refuses to start above **Maximum Claude Code version**, a setting that applies only to that tool. Neither limit exists by default.

**The Config page has no Claude Code section.**
While Claude Code is in early access, the section appears once the agency has access.

**Claude Code settings are not reaching a member.**
The command-line tool receives them after the member signs in. Code sessions in Claude Desktop can receive them in version 2.9939.2 or later.

**`/loop` is unavailable, and nothing in the Claude Code section explains it.**
Other categories govern Claude Code too. Turning off **Scheduled tasks** under Product availability also turns off scheduling in Claude Code. Likewise, **Member-added connectors** under Integrations decides which other connectors members can use there.